**Four Misconceptions About Shell Scripting Against Claude Models on Google Cloud (Google managed)**

Developers who work from a terminal often carry assumptions into the Google-managed Claude offering on Agent Platform that don't hold there.

*"The `ant` CLI will do for quick tests."* The `ant` CLI has no support for this offering. The ways to call it are cURL and the Anthropic client SDK.

*"One URL serves streaming and non-streaming calls."* The suffix of the Agent Platform endpoint URL differs. A regular request goes to a URL ending in `:rawPredict`, and a streaming request goes to one ending in `:streamRawPredict`.

*"I switch models by editing the JSON."* The endpoint URL is where the model is named, and a cURL body must leave `model` out. A body looks like this:

```json
{
  "anthropic_version": "vertex-2023-10-16",
  "max_tokens": 1024,
  "messages": [{"role": "user", "content": "Hey Claude!"}]
}
```

SDK code is different on the surface: it still passes `model`, and the SDK relocates the value to the URL.

*"I logged in for the SDK, so the token command is ready."* The SDK client authenticates with Application Default Credentials, which you might set up using `gcloud auth application-default login`. A token for cURL can come from `gcloud auth print-access-token`, which uses the login of the gcloud CLI itself. Establish that login beforehand with either `gcloud init` or `gcloud auth login`:

```bash
gcloud auth login
gcloud auth print-access-token
```